**Six kinds of competitor in the asset-comps skill**

Six groupings cover every competing drug that the asset-comps skill lists in Phase 1: `same_target`, `target_specific_soc`, `baseline_soc`, `adjacent_mechanism`, `other_pipeline` and `withdrawn_failed`, where "soc" abbreviates standard of care. Each drug receives one of these as its `category` value in `enumeration.json`. The same entry stores a numeric `threat_level`, and it collects code names, brand names or a regional partner's name for the drug under `aliases`. The skill is part of the anthropics/life-sciences repository on GitHub.